**I'm an Owner on Enterprise. Can I give only some people cloud sessions or Remote Control in Claude Code?**

Yes, through custom roles. The Claude Code 2.1.310 release (October 23, 2026) added permissions for Claude Code cloud sessions and for Remote Control to Enterprise custom roles, so Owners can control access to each one by role. The admin settings changed in the same release. Turning on Cloud sessions or Remote Control began asking for confirmation and listing the custom roles that have that permission. Use that list to check which roles hold the permission before you confirm.